Claude scheduled tasks can use a folder on your computer, with a condition: the computer must stay on and awake, with the Claude desktop app open, so that Claude can access the folder. For example, a task set for Monday at 9am that writes a refreshed forecast model to a local folder needs the machine and the app running at that time.